**Lefebvre on Travelers' AI partnerships**

Lefebvre, speaking for Travelers in Anthropic's customer case study "Deepening risk expertise through AI," described the company's approach to AI partners this way: "From the very beginning, we wanted to partner with leading AI organizations." The remark appears in the background portion of the case study, just before the account of Travelers' January 2026 rollout of Claude assistants.